**Confirming a token's limits before handing it to untrusted code**

Code that you don't fully control should be able to bill one customer and nobody else. With Linked billing, in the Claude Platform OAuth beta, you can see that limit in action. Send a request with the customer's OAuth access token while naming another of your user profiles, and look for `400 invalid_request_error`. Next, refresh the tokens, let a few minutes pass, and send a request with the access token from before the refresh. The answer to look for this time is `401 authentication_error`.